# Questions about email labels in Claude for Outlook

These answers cover sensitivity label blocking, the Enterprise plan setting that stops Claude from reading content with chosen Microsoft Purview sensitivity labels. It applies to members signed in with an account in the Claude organization.

**Where does Claude for Outlook get an email's label?**
Microsoft Graph supplies the label of a received email. Outlook supplies the label of a draft.

**What does "Claude is unavailable for this email" mean?**
The email or draft has a blocked label. Select a different email, or ask your admin.

**I relabeled my draft. When does the pane notice?**
Normally at once. If it lags, Claude reads the label again the next time you do something in the pane.

**Why do I see "Can't check this email's label"?**
Claude either failed to read the label or failed to load your organization's list. Select "Try again" and complete the Microsoft sign-in. Should the screen say "This Outlook client doesn't support Microsoft Graph sign-in", update Outlook or switch to Outlook on the web. In other cases, ask your admin to check Microsoft Graph consent.

**Who grants that consent, and when?**
A Microsoft 365 admin grants it, and should do so before a label is blocked. Without it, received email shows the "Can't check this email's label" message.

**Why does every draft show the message?**
Some older versions of Outlook behave this way while the organization blocks at least one label. Updating Outlook or using Outlook on the web resolves it.

**Why does it appear in a shared or delegated mailbox?**
Claude for Outlook does not support shared or delegated mailboxes, so email there shows "Can't check this email's label" while at least one label is blocked.